Forty lines of `if` statements sit in a wedding seating planner's C# backend. They rebuild Claude's last reply piece by piece so that it can join the chat history, and any kind of block that the author didn't anticipate gets dropped.

One statement replaces all of it when calling the Claude API through `client.Beta.Messages.Create`. In the Anthropic C# SDK, response blocks (`BetaContentBlock`) can't be assigned to request blocks (`BetaContentBlockParam`), but each response block exposes its JSON as `Json`. Wrapping that JSON produces a request block, and the resulting list becomes the content of an assistant turn. This keeps thinking blocks and the blocks of the beta compaction feature intact. Below, `resp` is the `BetaMessage` and `messages` is the history sent with the next request:

```csharp
using System.Linq;
using Anthropic.Models.Beta.Messages;

messages.Add(new BetaAssistantMessageParam { Content = resp.Content.Select(b => new BetaContentBlockParam(b.Json)).ToList() });
```